**I set a fallback model and still got a refusal**

*I thought adding `fallbacks` to my Claude Fable 5.2 request guaranteed an answer, yet `stop_reason` came back as `"refusal"`. Also, how do I tell which model wrote the reply?*

A fallback is no guarantee, because the fallback model can refuse too. When a Messages API request uses the beta `fallbacks` parameter and the final response has `stop_reason: "refusal"`, the entire chain refused. Your code still needs to handle that case.

The response's `model` field names the model that produced the message. With the JSON stored in `$response`, `jq` reads both values:

```bash
# Model that produced the message
echo "$response" | jq -r '.model'

# "refusal" here means the whole chain declined
echo "$response" | jq -r '.stop_reason'
```